**Q: So if I hand Claude a long document with dozens of tracked edits to make, the docx skill in claude-agent-sdk-demos has it work through them in small groups instead of all at once, yes?**

Yes. The skill's redlining workflow, its method for reviewing a Word document with tracked changes, groups related changes into batches of 3-10. The skill's stated reason is that this size makes debugging manageable while maintaining efficiency, and each batch is tested before Claude moves to the next. Comprehensive tracked changes are planned in markdown first and only then implemented in OOXML, the XML format of a .docx file. Batching does not permit skipping anything: the skill flags as critical that, for complete tracked changes, all changes must be implemented systematically.